**Q: I've maintained native Zoom SDK integrations for years and just inherited an Unreal one. What tends to shift or fall out of step over time?**

The Zoom plugin for Claude, in Anthropic's knowledge-work-plugins repository, has an Unreal Reference Map that names two "drift signals" to watch in Zoom's Meeting SDK Unreal wrapper, the layer that exposes the SDK through C++ and Blueprint.

The first is version lag: the wrapper's version may trail the latest native platform SDK versions. Coming from native work, compare the wrapper version you have against the native release you know.

The second is Blueprint changes: node names or signatures may change across Unreal wrapper releases. When you move to a different wrapper release, check that the Blueprint nodes your project uses still have the same names and signatures.